**Q: We've had Suspend session deletion on in Claude Desktop, on a third-party cloud, for a while. I assume that if I just leave the key in our configuration, it'll keep protecting old sessions after December 17?**

That assumption is wrong. From 12 pm PT on December 17, 2026, Claude Desktop version 4.16336.0 and later on third-party clouds ignore `sessionRetentionHold`, the key behind Suspend session deletion. The retention periods that you configured as an admin apply instead, so leaving the key in place on those versions protects nothing. Anthropic's changelog entry of November 3, 2026 warns that the idle sessions the setting kept are deleted for good unless you act before the cutoff. To keep them, set all three retention periods (chat, Cowork, and Code) to 3,650 days first.